**Q: Hi! Our app needs to manage permissions on Zoom Video Management channels: see them, add them, change them, remove them. What OAuth scopes go with that?**

Zoom Video Management has a Permissions group with four endpoints. The granular OAuth scopes reference in the partner-built Zoom plugin's oauth skill (`anthropics/knowledge-work-plugins`) lists them this way:

- List channel permissions: `video_mgmt:read:list_permissions`
- Create channel permissions: `video_mgmt:write:permissions`
- Update channel permissions: `video_mgmt:update:permissions`
- Delete channel permissions: `video_mgmt:delete:permissions`

Each also appears with `:admin` appended, as in `video_mgmt:update:permissions:admin`. Although the endpoint names all say "channel permissions", the scope strings don't contain the word `channel`. Reading uses `list_permissions`, and the other three actions use plain `permissions`.